One string, `claude-fable-5`, is hard-coded throughout a property-management chatbot that runs on Microsoft Foundry. A new customer wants the same bot deployed on Amazon Bedrock, and the developer assumes the string carries over.

It does not, because Claude Fable 5's model ID depends on the platform. The plain ID works on the Claude API, Microsoft Foundry, Claude Platform on AWS, and Claude Models on Google Cloud (both Google managed and Anthropic managed). Amazon Bedrock uses `anthropic.claude-fable-5`, and Amazon Bedrock (bedrock-runtime) uses `global.anthropic.claude-fable-5`. A small Python lookup, with keys of the developer's choosing, replaces the hard-coded value:

```python
FABLE_5_IDS = {
    "claude_api": "claude-fable-5",
    "foundry": "claude-fable-5",
    "claude_platform_on_aws": "claude-fable-5",
    "google_cloud_google_managed": "claude-fable-5",
    "google_cloud_anthropic_managed": "claude-fable-5",
    "bedrock": "anthropic.claude-fable-5",
    "bedrock_runtime": "global.anthropic.claude-fable-5",
}
```

Claude Platform on AWS and Amazon Bedrock are separate platforms, and only the Bedrock IDs carry a prefix.